**Q: What does Anthropic's KYC screener template actually do with a case? Who sees its escalations?**

KYC screener assembles entity files, reviews source documents, and packages escalations for compliance review, so its escalations are prepared for compliance to examine. KYC stands for know your customer. The template is one of Anthropic's ten pre-built finance agent reference architectures and belongs to the finance and operations group. It packages the skills, tools, and data connections the screening workflow needs, and firms can customize it to their data sources and review steps. Anthropic's guide for the financial industry says analysts review, iterate on, and approve agent outputs before anything moves downstream.